The operations manager of a game studio finds the ticket assistant's replies too long. She asks a developer to reword its instructions, and he worries that doing so will leave them with a second agent alongside the first.

The Linear × Claude Managed Agents quickstart in the anthropics/claude-quickstarts repository updates the existing agent. To change the model, prompt or tools, he edits the agent's file, `agents/linear-assistant.md`, where the frontmatter is the configuration and the prose is the system prompt. He then runs the `ant` CLI command bare, with no arguments:

```bash
ant apply
```

A bare `ant apply` reconciles every file that the lockfile tracks. The lockfile is `claude-lock.json`, where the agent and environment IDs were recorded at creation. The command publishes a new version of the same agent.